Base64 encoding is the SDK's job when a Rust program attaches media to a Claude API message. With the beta `anthropic` crate, a report in PDF form becomes a block through `DocumentBlockParam::from_pdf_bytes(bytes)`. For a picture accompanied by a question, place both blocks in an array inside a single user message, building the picture with `ImageBlockParam::from_bytes`:

```rust
MessageParam::user([
    ImageBlockParam::from_bytes(bytes, Base64ImageSourceMediaType::Png).into(),
    ContentBlockParam::text("What does the sign say?"),
])
```